"Qualified" is the Zero Data Retention (ZDR) eligibility of structured outputs, the Claude Platform feature in which a JSON schema sent with the request governs the format of the response. Three terms come with that label. Neither the prompts nor Claude's outputs are stored. The JSON schema, and nothing else, is cached for up to 24 hours since it was last used. Restrictions apply to Covered Models.